# Checklist: your first session on a new computer after a Claude Desktop export

This checklist is for people using Claude Desktop with Claude for Government whose organization allows moving data between computers. It assumes that you already exported your data to a zip file on the old computer and copied that file to the new one.

- [ ] **Set up Code folders before importing.** Code is the part of Claude Desktop for software work. If you use it, copy the folders you work in to the same place on the new computer. Open each folder in Code and select **Trust workspace**.
- [ ] **Run the import.** In **Settings**, under **Import and export**, select **Import** and then **Choose file**. Pick the zip file, select **Continue**, and select **Import**.
- [ ] **Say whose file it is.** Claude Desktop asks whether the file is your own export. Select **Import as my own** if you made the file yourself.
- [ ] **Read the report.** The dialog shows what came over when the import finishes. Select **Done**, then look for chats in the sidebar and projects under **Projects**.
- [ ] **Know what arrived.** **Import as my own** brings your conversations, their files, and Claude's memory. Saved skills, uploaded plugins, and scheduled tasks arrive too if your organization allows them, and they arrive turned off.
- [ ] **Accept project instructions.** Until you accept the instructions of an imported project, Claude won't follow them.
- [ ] **Resume a chat.** Open an imported chat and send a message. Claude asks for confirmation the first time in each imported chat, and **Trust and resume** lets the conversation continue.